**My coding assistant mixes trivial questions with hard refactors in a single Claude conversation. Can effort change from message to message, and where would that setting go?**

It can. Per-message `effort` is set through `output_config` on a system message, under the beta `mid-conversation-output-config-2026-07-01`. The beta runs on the Claude API, Claude Platform on AWS, Amazon Bedrock, Google Cloud Vertex AI and Microsoft Foundry. On the Claude API and Vertex AI, any organization that sends the header can use it.

Supported models are Claude Opus 5, Opus 5.5, Opus 5.6, Sonnet 5.5, Sonnet 5.6, Haiku 5.5, Fable 5.1, Fable 5.2, Mythos 5.1 and Mythos 5.2. Sonnet 5.5 and Haiku 5.5 need thinking on. Some platforms carry a shorter list; Claude Platform on AWS, for example, leaves out the Mythos models.